A graduate student, Anneke, maintains her lab's analysis code and wants to read the workflow file that gates AI-written changes before she commits it. This is the example for Agent Approval Check, from anthropics/claude-code-action:

```yaml
name: agent-approval-check
on:
  pull_request_target:
    types: [opened, synchronize, reopened, ready_for_review]
  issue_comment:
    types: [created]
permissions:
  contents: read
  pull-requests: write
  statuses: write
jobs:
  check:
    if: github.event_name != 'issue_comment' || github.event.issue.pull_request
    runs-on: ubuntu-latest
    steps:
      - uses: anthropics/claude-code-action/agent-approval-check@main
        with:
          required_approvals: 2
          agent_emails: noreply@anthropic.com
          agent_logins: claude[bot],claude-code[bot]
```

It triggers on four `pull_request_target` types and on newly created `issue_comment` events. The permissions grant read access to contents and write access to pull requests and statuses; the action posts a sticky PR comment and a commit status. The `if` line lets a comment event through only when the comment is on a pull request. The single step runs the action from `@main`.